**I sent a system instruction ten turns ago and now need different behavior. Should I rewrite it or delete it?**

Do neither; append a new `role: "system"` message with the updated instruction. In the Claude Messages API, editing or removing a mid-conversation system message you already sent invalidates the prompt cache from its position onward. On models with preserved thinking it also invalidates all later thinking blocks, and the request can fail with a 400 error.

When you know guidance is for a single turn, send it turn-scoped from the outset (beta header `mid-conversation-system-clear-at-2026-08-21`) and leave it in the array afterward:

```json
{
  "role": "system",
  "clear_at": "next_user_message",
  "content": "The reader is on call: keep this reply under 50 words."
}
```

It stops rendering once a later user message exists, with no deletion needed.